AI agents, MCP servers, batch jobs and Agent Drives can all be deployed with the help of the same skill that is used to create Blaxel cloud sandboxes. Those four kinds of deployment are covered in addition to the sandbox work. The skill in question is blaxel-sdk, which comes with the Blaxel plugin listed in Claude's plugin marketplace.